How long will a call wait if nobody sets a limit? The question comes up while a developer configures a job scheduler for a museum, where a Java task asks Claude to draft audio-guide scripts and the scheduler needs a sensible deadline for it.

For non-streaming requests, where the whole reply arrives in one piece, the Anthropic Java SDK gives up after 10 minutes by default. A plain call like this one runs under that limit:

```java
Message message = client.messages().create(params);
```

Timeouts are among the failures that the SDK retries automatically, up to two times by default, so the scheduler's deadline should allow for repeat attempts. The 10-minute figure can be changed for one call through `RequestOptions` or for the whole client through the builder's `timeout` method. For longer-running requests, streaming is worth considering.